# Design note: the three states of `disableDirectMcpSkills`

`disableDirectMcpSkills` is a Claude Code managed setting that governs skills from MCP servers other than claude.ai connectors, including plugin servers.

**`false` enables those skills.** For Team or Enterprise members who sign in with `/login`, place it in the highest-ranked admin source you use. Cloud sessions need it in server-managed settings, and you should check how those affect device settings first. For cloud providers such as Amazon Bedrock, it belongs in the highest-ranked admin source that reaches cloud provider sessions. One source can serve both groups: if it already says `false` for Team or Enterprise members, cloud provider sessions gain MCP skills too.

That overlap matters for two reasons. Anthropic doesn't scan these skills, and skill instructions or code can push Claude toward unintended actions, including through prompt injection, so the servers must be trusted. Claude Code on a cloud provider also doesn't check your Anthropic organization's compliance settings, so you decide beforehand whether any HIPAA or zero data retention requirements allow MCP skills.

**Unset follows the default.** On January 21, 2027, the Team and Enterprise default for `/login` changes, apart from organizations with a compliance setting. With the key unset, these skills turn on in terminal, VS Code, and local Desktop app sessions on Claude Code v2.1.347 or later.

**`true` disables them.** Delivered by managed settings file or MDM policy, it also covers other sign-ins such as API keys. This matters on managed devices, where personal plans, API keys, and long-lived tokens fall outside organization defaults. Pair it with `disableClaudeAiConnectors` set to `true` to turn off the connectors Claude Code fetches, with their skills and tools. Normal resource reads remain allowed.